**`--scope org:admin` replaces a login's default scopes**

`--scope org:admin` is the sign-in option that gives a login the `org:admin` OAuth scope. It swaps out the default scopes and does not stack on top of them. That matters for the Anthropic Terraform provider on the Claude API, because Claude Managed Agents resources such as `anthropic_beta_agent` and `anthropic_skill` need a login that has the default scopes. Federation is equally strict for these resources: the federation rule must carry `workspace:developer`, and every other scope fails.